# How plan changes affect monthly API credits on Max, Ultra, and Team

Claude's Max, Ultra, and Team plans include monthly credits for the Claude Platform, which are deposited in a Claude Console organization linked to the plan. The entitlement depends on the subscription, so a change of plan changes what arrives next. Three kinds of change have defined outcomes.

**Leaving eligibility.** Canceling, receiving a refund, or downgrading to an ineligible plan ends future deposits. Pro is one such plan: Pro subscribers can't get the credit, and neither can Free or Enterprise. The credits already in the Console organization remain usable up to their expiry date. Unused credits expire at the end of each billing cycle, and the Billing page in the Claude Console shows the amount and expiry date.

**Moving up from Max to Ultra.** Max provides $100 a month and Ultra provides $200. A subscriber who upgrades doesn't have to wait for the next payment to see a difference. Prorated credits are granted right away, and every billing cycle after that brings $200.

**Moving from Max or Ultra to Team.** This change breaks the connection between plan and Console. The link made under Max or Ultra ends, and the team's credits need a claim of their own. Only a Team Owner or Primary Owner can make that claim, and only after the Team plan has been active for seven days.

| Change | Result for API credits |
| --- | --- |
| Cancel, refund, or downgrade to an ineligible plan | No new credits; existing ones last until they expire |
| Max to Ultra | Prorated credits immediately, then $200 per cycle |
| Max or Ultra to Team | Link ends; an owner claims after seven days on Team |